**Q: How do I get a product photo into a Canva autofill image field?**

The gotchas file of the social-content-engine skill, part of Anthropic's small-business plugin in the anthropics/knowledge-work-plugins GitHub repository, lays out four steps. Upload the photo, poll the upload job until it succeeds, take the asset's ID from the response, and give that exact ID to the image field.

```
POST /v1/asset-uploads
GET  /v1/asset-uploads/{job_id}   (repeat until status == "success")
extract asset.id from the response
pass that exact ID into the autofill image field
```

The polling step comes before the extraction, because the skill reads `asset.id` only once the upload job reports `status == "success"`.